**Which Claude models can power a Managed Agents agent, by family**

Four model families appear among the identifiers available when creating an agent in Claude Managed Agents (beta):

- Opus: `claude-opus-5-6`, `claude-opus-5-5`, `claude-opus-5`, `claude-opus-4-8`, `claude-opus-4-7`, `claude-opus-4-6`
- Sonnet: `claude-sonnet-5-6`, `claude-sonnet-5-5`, `claude-sonnet-5`, `claude-sonnet-4-6`
- Fable: `claude-fable-5-2`, `claude-fable-5-1`, `claude-fable-5`
- Haiku: `claude-haiku-5-5`, `claude-haiku-4-5`, `claude-haiku-4-5-20251001`

Any of these strings goes in the `model` parameter of the Claude API's Create Agent request, `POST /v1/agents`, sent with the `managed-agents-2026-04-01` beta header value.